A live ad is public, bears the owner's brand and starts spending at once, so the owner should see all of it before approving. That means the headline, body, destination link, call to action, audience and budget exactly as they will run, plus the image, as in this line of the approval block:

```
Image:       <the Canva asset, or the brief if Canva is not connected>
```

Claude receives this instruction from the ad-manager skill's Change Playbook in Anthropic's small-business plugin, which ranks publishing a new ad as the skill's highest-risk action.